**First week with Claude Platform on AWS, and I see "classifier refusals" mentioned for two different APIs. What's the difference in coverage?**

A classifier refusal is what you receive when a safety classifier, a check on requests and responses, declines: a normal response with no answer or only part of one. On Claude Platform on AWS the two APIs differ in status only. The Messages API is Available, and Managed Agents is Beta. Each covers the same nine models: Claude Fable 5.2, 5.1 and 5, Claude Opus 5.6, 5.5 and 5, Claude Sonnet 5.6 and 5.5, and Claude Haiku 5.5. No Claude Mythos model is listed for either API on this platform.